**Billed for a response that ignored my schema**

*No exception was raised, the status was 200, the body wasn't my JSON, and tokens were charged. How does that happen with a schema in place on the Claude API?*

Look at `stop_reason`. If it reads `"refusal"`, Claude declined the request for safety reasons. Structured outputs don't remove Claude's safety and helpfulness properties, and a safety refusal has three traits:

- The status code is 200, with `stop_reason: "refusal"`.
- The tokens generated are billed.
- The output might not match your schema, since the refusal message takes precedence over schema constraints.

Error handling that relies on HTTP status alone will miss this case. Parse JSON output only when `stop_reason` is `end_turn`.